Three to five real examples and a sentence describing what makes a case difficult in the domain are the prerequisites for generating test inputs for a Claude-powered app. With those in hand, new cases are written as variations on the developer's examples, which avoids the simplistic output that comes from working off the prompt by itself. The `/claude-api build-eval` workflow requires this anchoring whenever it falls back on synthesizing inputs from the codebase.